**When a policy change misses a multiagent session**

An agent has been switched to require approval, yet new multiagent sessions that include it don't show the new behavior. In the Claude Managed Agents beta on Amazon Bedrock, updating the listed agent alone does not carry the permission policy change into those sessions. A second update is needed, made to the agent that holds the list, so that it names the version the first update produced. That listing agent is the coordinator, and until it names the new version, its new sessions run without the change.